**My streaming-style JSON reader expects a strict tool's arguments in the sequence that `input_schema` lists them. Is that safe with Claude Opus 5.6?**

That reader will break sooner or later. On Claude Opus 5.6, every field of a strict tool's input can arrive in any order, whether it's required or optional. In structured outputs, optional fields can come in any order as well.

Look values up by key instead of by position. For a `get_weather` tool with `city` and `unit` fields, both of these inputs are possible, and they mean the same thing:

```json
{"city": "Paris", "unit": "celsius"}
```

```json
{"unit": "celsius", "city": "Paris"}
```

Review this when migrating from Claude Opus 5.5 and earlier Opus models or from Claude Sonnet 5.5 or 5.